**Questions new Agent Skill authors ask about enterprise approval on Claude Platform**

*My Skill is only a folder of instructions. Why does it need an evaluation?*
An Agent Skill is a directory holding a `SKILL.md` file and any bundled scripts or resources, and it changes what a Claude agent does. A Skill that fires at the wrong moment, collides with another Skill, or gives poor instructions can make the agent perform worse. For that reason, an enterprise should require an evaluation of every Skill before it reaches production.

*What do I have to submit?*
Each Skill needs its own evaluation suite of 3–5 representative queries. The set must include requests that should activate the Skill, requests that should leave it inactive, and ambiguous edge cases.

*What will the approvers judge?*
They apply five gates:

1. Triggering accuracy
2. Isolation behavior
3. Coexistence with other Skills
4. Instruction following
5. Output quality

These gates are meant to be in place before any Skill is deployed.

*Is a passing evaluation enough?*
No. Approval also requires a security review that follows the review checklist, which includes steps such as reading all directory content, running scripts in a sandbox, and looking for hardcoded credentials. The evaluation suite and the security review are separate requirements, and both come before approval.

*I know this Skill better than anyone. Can I review it myself?*
Separation of duties rules that out. The person who wrote a Skill should not be the person who reviews it, so ask your admin to assign someone else.